**Signed-in accounts in a browser that Claude controls**

Before a browser profile is used in a Claude agent, check which accounts it is logged in to. If you would not give Claude an account's data, or let Claude act through that account, the profile must be signed out of it. The reason is script execution: a script in a page can use that page's cookies, storage, and active sessions. In the browser toolset of the Python and TypeScript Claude SDKs, which is in beta, the member that carries this authority is `javascript_exec`.